Luis administers developer tooling for a hospital IT group and is writing an onboarding sheet. His engineers want Claude Code to know the health data exchange standard they work with, and Luis needs the exact names to put on the sheet, since his draft has three different guesses.

The FHIR Developer agent skill, which gives Claude Code specialized knowledge of the HL7 FHIR R4 standard, is distributed as a Claude Code plugin. Three identifiers matter. The plugin is `fhir-developer`, it lives in the plugin marketplace called `healthcare`, and that marketplace is added from `anthropics/healthcare`. The install command joins the plugin name and the marketplace name with an `@` sign. Luis puts these two lines on his sheet:

```
/plugin marketplace add anthropics/healthcare
/plugin install fhir-developer@healthcare
```